**Q: I've supervised clinic students for years, and they already complain about paperwork. What justification does the legal-clinic plugin give for logging every client contact?**

The README for the `client-comms/` folder in Anthropic's Claude for Law School Clinics plugin (`legal-clinic`, in anthropics/claude-for-legal) gives four reasons. The first is malpractice defense: a claim that "we communicated X on date Y" needs a record behind it. The second is continuity at handoff, when a case passes from one student to another. Pattern visibility comes third, since a running log shows trends across many contacts. The last is client file retention: the README states that law school clinics have retention obligations and that the communication log is part of the complete client file.